Meaningful themes, distinct destinations and analysis-friendly names are the features of the clean hierarchy that one skill for ChatGPT Ads sets out to build. Automations.app includes it among the 19 educational skills in its Claude marketplace plugin, OpenAI Ads Optimizer, which is not affiliated with OpenAI. The skill is called ad-group-architecture.